Leaving scientists more time for design decisions and results interpretation is the purpose Anthropic gives for one of its research products. The approach is to take over the work that would otherwise fill those hours: pipeline assembly, database wrangling and figure iteration. The product is Claude Science, and Anthropic's product guide for it says it was built for the repetitive workstreams and the most analysis-heavy parts of a scientist's job.